**Q: Just checking: in `anthropic_beta_agent`, an Anthropic skill is referenced by a short name, but a custom skill needs its `skill_...` ID?**

Yes, the two kinds are identified differently. In the Anthropic Terraform provider's `anthropic_beta_agent` resource, `skills.anthropic.skill_id` is the identifier of an Anthropic skill, for example "xlsx". `skills.custom.skill_id` is the tagged ID of a custom skill, a value of the form "skill_01XJ5...". The attribute has the same name and the same String type in both blocks, so the enclosing block tells you which kind of value belongs there.

```terraform
skills = [
  { anthropic = { skill_id = "xlsx" } },
  { custom = { skill_id = "skill_01XJ5..." } }
]
```

The custom value shown here is truncated. Replace it with the full ID of your skill.